Claude Desktop 6.28899.2 and later, on third-party (3P), don't count certain actions as activity for `chatSessionRetentionDays` and `taskSessionRetentionDays`: turning a connector or tool on or off, and renaming or pinning a chat or task without sending a message. Earlier versions keep an idle chat or task for one more period after such actions. From Claude Desktop 3.1623.0 until 6.28899.2, toggling a connector or tool can keep all of that user's idle chats and tasks. Renaming or pinning affects only that chat or task.